**Storage setup is finished and `ANTHROPIC_AUTH_TOKEN` is still exported in my shell. Anything to clean up before creating customer profiles?**

Yes. That variable holds the short-lived admin token that you exported from the `ant` CLI's admin profile to save buckets and keys for Enterprise Frontier Safeguards (EFS, in beta) on Claude Models on Google Cloud (Google managed). Before you onboard your first end customer, meaning a customer to whom your platform serves Claude, remove it:

```bash
unset ANTHROPIC_AUTH_TOKEN
```

Leave the admin profile in the `ant` CLI as well. For the onboarding calls, such as creating user profiles, you have two options: sign in with the CLI to your default workspace, or use another credential meant for onboarding calls.